Maximizing the "marginal returns to intelligence" requires a company to change completely how it works. That claim began as a hypothesis at Rakuten, the global technology company with over 70 businesses, and Rakuten considers it validated by its own experience deploying agents. The person who reported it as the company's biggest learning was Yusuke Kaji, Rakuten's General Manager of AI for Business, in a Q&A with Anthropic on Claude Managed Agents.